**Up to 20 matches from a plain-language element search**

Twenty is the most matches that the Claude API's beta browser toolset returns when it searches a page for elements by description. The description is written in ordinary language, for example "add to cart button" or "search bar", and the matches are returned with element references. The action that performs this search is named `find`, and the beta Messages reference calls its input `BetaBrowserFindInput`.

```json
{ "query": "search bar" }
```